**Choosing among several connected browsers for Claude in Chrome**

With more than one browser connected to Claude in Chrome, Claude Code users gained control over which one was used as of version 2.1.154 (May 28, 2026). If a browser action ran while several were connected, the selection could happen right in the chat. The other way to choose was to run `/chrome` and open "Select browser…".